Three people sit in the kickoff meeting at a ski resort group: an organization owner for Claude Enterprise, a backend developer, and a finance analyst. They want Claude spend split by resort and need to know who does what.

Project tags, in beta for Claude Enterprise, divide the work into three steps. First, the organization owner creates the tag keys, the categories to report on such as `cost_code` and `team`. That happens in claude.ai, on the tags page at https://claude.ai/admin-settings/tags under **Organization settings**. Second, the developer's system sets each claude.ai project's values, such as `CC-4410`, through the Admin API with the `ce-project-tags-2026-10-09` beta header. Third, a report adds up usage and cost by value, which gives the analyst one total per code. The developer's step depends on the owner's, since a tag key is a prerequisite for tagging.